A library's research assistant sends only each patron's newest question and relies on the server for the rest. Whenever such a call fails, the developer's blanket handler resends everything, hiding unrelated failures too.

This is a message thread (beta, `message-threads-2026-08-12`) on Claude's Messages API, and only certain error codes call for a replay. A replay sends `system`, your own full history and the new messages in a fresh request with `thread={"type": "create"}`. It fits a continue request that fails with `thread_not_found`, `thread_already_continued` or `thread_continue_in_flight`. In Python, where `code` is the body's `error.details.error_code`, `replayed` marks a previous reply that came from a replay, and `threaded` says whether to keep sending `thread`:

```python
# inside: except anthropic.APIStatusError
if code == "thread_unsupported_request" or (code == "thread_not_found" and replayed):
    threaded = False
elif code not in ("thread_not_found", "thread_already_continued", "thread_continue_in_flight"):
    raise
```

The first branch drops the thread for that conversation instead of replaying. Any unlisted error is re-raised.